So that controllers at Morgan Stanley can devote more time to analysis, judgment, and strategic decisions, an AI agent helps them look into breaks, which are financial records that differ across systems. It draws on the controllers' own expertise and proposes actions that they then review. Anthropic reported on December 18, 2026 that this agent, built by Morgan Stanley and Anthropic with Claude Sonnet 4.6, was running in production.